One hundred values is the most that a Claude Managed Agents stream request can send when opting in to live previews, and a 101st produces a 400 error. The same status comes back for an unrecognized entry, meaning anything besides `agent.message` or `agent.thinking`. A client that copies its whole list of event types into the request therefore fails to open the stream. Both limits belong to the `event_deltas[]` query parameter of the beta event deltas feature.